**Collapsing tool activity and thinking in the VS Code chat panel**

A Claude Code conversation in VS Code can be made easier to scan by tucking Claude's thinking, its tool calls and their results into rows that you expand when needed. The most recent to-do list is an exception and remains on screen, as long as the extension is v2.1.225 or newer. This view is off by default. To get it, use extension v2.1.221 or later and enable `claudeCode.focusView`.